No two MCP tunnels ever share a hostname. Anthropic picks one for each tunnel, keeps it globally unique, and does not hand it out again, not even once the tunnel has been archived. Traffic to MCP servers on subdomains of this hostname is routed through that tunnel. In the Anthropic Terraform provider, the hostname can be read, but not written, as the `domain` attribute of `anthropic_beta_tunnel`.